**Q: The MCP Inspector mangled my `mcp.json`! I had `"type": "http"` and `"protocolEra": "legacy"`, and after a save the type changed and the other line vanished. Is this a bug?**

Both changes are intended, and the entry means the same thing as before. When the MCP Inspector writes a catalog (its writable server list) back to disk, it omits any field that equals its default, which keeps diffs minimal. `legacy` is the default for `protocolEra`, so that line was dropped.

The type changed because `"type": "http"` is accepted as an alias of `"streamable-http"` and is written back in the long form. To keep a file untouched, open it with `--config <path>` instead of `--catalog <path>`: a config file is served as-is and never written.